**Design note: a flat team for a source-research agent on Claude Managed Agents**

**Context.** The product researches several sources and summarizes them. It uses a multiagent session in Claude Managed Agents (beta), in which a coordinator agent delegates to a roster of agents. The configuration uses the `multiagent_20261001` type, which is not offered on Amazon Bedrock.

**Shape of the team.** An early sketch had the coordinator calling topic leads, each with workers of its own. That structure cannot be saved. Delegation goes one level deep, and rostering any agent that has `multiagent` set, whether as `multiagent_20261001` or the older `coordinator` type, makes the create or update fail validation. The team is therefore flat.

**Number of members.** The cap is 20 unique agents, and the design needs far fewer. A single reader agent is listed once, and the coordinator spawns multiple copies when several sources need reading.

**Entry forms.** Three forms are available: a bare ID string like `"agent_abc123"`, an agent reference `{type: "agent", id, version?}`, and `{type: "self"}`. The reader is listed by agent reference, and a `self` entry lets the coordinator spawn copies of itself for harder pieces.

**Per-session changes.** Sessions created with `agent_with_overrides` alter the coordinator and the `self` copies alike. The reader, being referenced by ID, keeps the configuration it was created with because overrides do not propagate to it.

**Client work.** The client passes the coordinator's ID to `sessions.create()` and supplies no roster there, since the roster is resolved from the coordinator's config.